A developer who wants a Claude Managed Agents agent to get mid-turn guidance from a stronger model might look for a tool definition to add or a second agent to create first. Neither is how it works. The stronger model is declared in the roster, which is the `multiagent.agents` list that also holds any specialists. With the Python SDK and the `managed-agents-2026-04-01` beta header, the list gains one item:

```python
{"type": "advisor", "model": "claude-opus-5-5"}
```

That item, identified by `"type": "advisor"`, is the advisor entry.